On-demand operation is an alternative to the always-on loop for a self-hosted Claude Managed Agents environment. `EnvironmentWorker.run()` keeps polling Anthropic's work queue until it is cancelled. A team that would rather have its worker wake when a session run begins can let a webhook be the trigger, then empty the queue and stop polling. The event type to register for this purpose is `session.status_run_started`. The receiving endpoint verifies the delivery before it acts, and the queue drain runs as a background task rather than inside the HTTP handler.